**Download file content (Claude Compliance API)**

"Download file content" is an endpoint in the Claude Compliance API. Its route is:

```
GET /v1/compliance/apps/chats/files/{claude_file_id}/content
```

A request to it returns the binary content of a file that was referenced in chat messages. The file is picked out by the `claude_file_id` segment of the path, which holds the file's ID. The response is the file's data itself, so a caller that sends this GET request receives bytes to save. Image files are a special case: depending on creation date and whether the original is available, they arrive either as the original or usually as a JPEG copy.